Because `files.store.backend` has no default, a self-hosted Claude Managed Agents server starts with the Files API turned off. The key, whose variable is `CMA_FILES__STORE__BACKEND`, names where file contents are kept, and it accepts `azure`, `gcs`, `s3`, or `directory`. Each of `azure`, `gcs`, and `s3` requires `store.backend: postgres`. The remaining value, `directory`, is meant for servers that run on one host.